**Q: Why would an organization's president be fine with giving up data that could be useful? I'm thinking of Ai-jen Poo and Ask Aya.**

A: Her reason is trust. The National Domestic Workers Alliance (NDWA) deletes conversation data from Ask Aya, its Claude-based support tool, after seven days. Poo, NDWA's Co-founder and President, told Anthropic that trust in institutions, government, and politics is a big problem in the country. She argued that worker organizations like NDWA are among the last institutions that working people actually do trust. Her conclusion was: "So it's worth not having that data, because that trust is worth more than anything."